A student moving into a dorm has twenty minutes before class and needs bedding, a lamp, storage and a backpack. Four options for each would leave him comparing products instead of finishing the list.

The shopping agent in Anthropic's anthropics/commerce-agents repository addresses this through its `planning-goals` skill, which governs plans made of several steps. The skill has Claude attach one pick per step. A second option is added only where the choice costs the customer something either way, and the skill's example is price against durability. For the student, the lamp step would carry one lamp. The backpack step might carry two, a cheaper bag and a sturdier one, if choosing either means giving something up.